A freelance programmer is building a scheduler for a language school, where a server books lessons on behalf of each teacher. He needs the exact request that creates the meeting.

The `createMeetingCommand` example in the Zoom plugin from anthropics/knowledge-work-plugins sends a `POST` to `https://api.zoom.us/v2/users/{hostUserId}/meetings`, authorized with a bearer token from the token broker. The input type marks `hostUserId` as the "explicit user for S2S", so the teacher's user is named in the path.

```ts
const token = await deps.tokenBroker.getToken();
const res = await fetch(
  `https://api.zoom.us/v2/users/${encodeURIComponent(input.hostUserId)}/meetings`,
  {
    method: 'POST',
    headers: {
      Authorization: `Bearer ${token}`,
      'Content-Type': 'application/json',
    },
    body: JSON.stringify({
      topic: input.topic,
      type: 2,
      start_time: input.startTime,
      duration: input.duration,
    }),
  },
);
```

The JSON body has four fields: `topic`, `type` fixed at `2`, `start_time` and `duration`. The host ID is URL-encoded before it enters the path.